# Annotated log: five channel setups through the Claude Tag API

A script ran Set Up Slack Channel, the setup request of the Claude Tag API (beta, Claude Enterprise organizations only), for five channels and wrote this summary:

```text
channel-a  404  no error code
channel-b  429  retry-after: 30
channel-c  409  slack_channel_set_up_settings_conflict
channel-d  503  no error code
channel-e  500
```

**channel-a.** Start in Slack, because a setup request confirms four conditions first. The channel must be in the workspace, must not be archived, and must be visible to Claude's Slack app, and the workspace must have the app installed. If the organization owns the workspace through an Enterprise Grid, the app must be installed on the Grid.

**channel-b.** Wait the 30 seconds that `retry-after` specifies, then resend. For a setup request there are two possible causes: the organization went over a Claude Tag API rate limit, or Slack limited the channel lookup.

**channel-c.** A `409` usually means that none of the requested changes were made. This code marks an exception, since the request might have set the channel up. The other exception isn't about setup: on a channel shared across workspaces of an Enterprise Grid, a change to the reply mode might have taken effect, and reading the channel shows whether it did.

**channel-d.** A `503` is usually temporary. On a setup request it carries no error code and doesn't say whether the change was stored, so the channel might already be set up. Resend the same request with exponential backoff and a limited number of retries.

**channel-e.** A `500` is an internal error, and it gets the same handling as the `503`. That unchanged resend is suitable for setup requests, but not for requests that create a Bundle or that are for a Bundle's repositories or plugins.